The Explore page is a new page for Claude artifacts that Anthropic announced as a product update. It helps a team find the artifacts that coworkers share and build on them. Along with the Explore page, Anthropic announced a public page for ideas. The update appeared under the headline "Find and build on artifacts your coworkers share."